**The desktop command on a Linux workstation**

Kwame builds embedded firmware on a Linux workstation with a graphical desktop. A colleague on another operating system keeps telling him to "just use the desktop command" in Claude Code, and Kwame has always assumed it wasn't offered on his machine.

That changed on December 3, 2026, when Claude Code 2.1.335 added both forms of the command on Linux desktops. Inside a running session, it is a slash command:

```
/desktop
```

From the shell, it is a flag:

```
claude --desktop
```

The addition was stated for Linux desktops, so it concerns Kwame's workstation with its desktop environment. Two days earlier, version 2.1.334 (December 1, 2026) had brought the same pair to Windows on Arm computers. Kwame can run `claude --version` to confirm that his installation is recent enough for the Linux support.